Bulbul Gupta, CEO and President of the community lender Pacific Community Ventures (PCV), described a division of labor in PCV's research when she spoke with Anthropic in June 2026. Claude helps PCV reach many more people, she said, but humans on PCV's team still do the analysis. In her words, "Deciding what their feedback actually means is the part that stays with us."